**Q: Does Claude read every single task when it audits a big eval set?**

It is told not to. The eval-audit-and-sweep skill from Anthropic's "Picking the Right Model" workshop notes that the harness and grader are code that can be read end to end, while the task set may hold hundreds or thousands of items that cannot. Its audit guide instructs Claude not to try reading every task inline and to work in three tiers instead:

1. **Tier 1:** programmatic checks over the full set.
2. **Tier 2:** a stratified sample for a close read.
3. **Tier 3:** a per-task LLM auditor, meaning one isolated model call for each task.